**Who can speak with Claude, and on which devices**

No paid subscription is needed to have a spoken conversation with Claude: Free users can do so, as can those on Pro, Max, Ultra, Team, and Enterprise. A phone running Claude Mobile on iOS or Android is the device the experience is designed to work best on, while Claude Desktop and the web support it too, and an Apple Watch offers a further way to talk with Claude. Spoken exchanges draw on the same regular usage limits that come with the subscription plan. The name of this feature is voice mode.